**`/pr` in Claude Code**

`/pr` is the Claude Code command for bringing a pull request into a session so that it can be reviewed or summarized. Type the command, add the pull request's URL, and then ask a question about the change:

```
> /pr https://github.com/example/api/pull/4471
> is the error handling solid?
```

The command is particularly useful when the pull request touches an area of the codebase that you don't know well. It has one prerequisite: the GitHub CLI must be authenticated. Running `gh auth login` once takes care of that.